**Q: Surely the general guidance on a Claude documentation page outranks a narrower latency technique when they conflict? I'd rather just follow the page.**

Neither side wins automatically. When a page's general advice and a specific latency method point different ways, state the conflict openly and let an eval on your workload decide which to follow. An eval here means running your own tasks both ways and comparing the results. Latency effects on the Claude API vary with the model, the workload, traffic load, time of day and the network, so general advice can't tell you how large an effect will be in your app. Set up both versions, time them, check the answers, and keep the one the eval supports.